December 14, 2026 is the date to beat for moving or downloading design projects that a person wants to keep. Up to then, originals remain where they were made, and the ones already moved to Claude are read-only. Afterward, whatever remains gets deleted at some later point under Anthropic's data retention practices. The date marks the closing of standalone Claude Design at claude.ai/design.